**Q: In single-agent-loop, does variant v3 correspond to the third item on the worklist?**

Not necessarily. The single-agent-loop skill, part of Anthropic's anthropics/single-agent-loop-kit repository, runs the eval as a new variant after each change to a multi-agent system, and it numbers those variants in the order the changes are made. Their place in the worklist, the list of planned changes in `single-loop/PLAN.md`, does not set the number. The first change made is `v1`, whichever row it occupies. If a team chooses to begin with the third worklist item, that change is scored as `v1`, not `v3`.